Dana, a recruiter whose company is on a Claude Team plan, built a plugin that helps her draft interview guides. Two teammates want it now, and her manager thinks the whole company could use it. She assumes only an owner can hand plugins out. Marketplaces are indeed how owners distribute plugins, but users have two routes of their own. Dana can share the plugin she built with specific colleagues or groups, or she can submit it to be published to the organization's library. Both depend on how her organization is configured: sharing and publishing are controlled on the "Policy" tab of Organization settings > Plugins & skills. If she submits the plugin for publication, it is reviewed on the "Requests" tab of that same settings page.